A freelance web developer returns from a client call to find that Claude Code has finished migrating a contact form and written a neat recap. Her habit is to skim the recap and push. She wants a better first step for work that she didn't watch.

To verify an unsupervised Claude Code run, she should start with the diff, meaning the actual changes to the files, rather than with Claude's summary. There are two steps, in this order:

1. Run `/code-review` in Claude Code to walk the changes and flag issues.
2. Read the changes herself:

```
git diff
```

The command gives her a list of possible problems, and her own reading shows what really changed, including any file that she didn't expect the run to touch.